**Q: The credential IDs in my Claude API vault are unreadable strings. When I pull one up, is there anything human-friendly that tells me what it is?**

Look at `display_name` and `metadata`. In the sample response from the Claude API's beta Retrieve a Credential endpoint, `GET /v1/vaults/{vault_id}/credentials/{credential_id}`, the vault credential carries both. This excerpt shows them next to the ID:

```json
{
  "id": "vcrd_011CZkZEMt8gZan2iYPQfSkw",
  "metadata": {
    "environment": "production"
  },
  "display_name": "Example credential"
}
```

Here `display_name` is the string `"Example credential"`, and `metadata` is an object with one key-value pair, `"environment": "production"`. These fields come back as part of the `BetaManagedAgentsCredential` object, which never includes the credential's sensitive fields.